Clicks, views, modeled results, conversions by interaction date and conversions by conversion date are to be kept apart, and every ad platform's attribution window and model are to be written down. Those are the instructions that Claude receives from one skill in the Ads Reporting & Optimization plugin, which Automations.app offers in the Claude marketplace. That skill is named `ads-attribution`.